Early in setup, an in-house counsel at a manufacturer said the company will "fight everything." Later she described its default as "settle quickly," and she also left one section blank. She is using Anthropic's claude-for-legal litigation-legal plugin and wonders which answer will be saved.

Before committing the plugin config, the `/cold-start-interview` skill tells Claude to re-read every captured answer in order to catch three kinds of mistake. For contradictions between answers, such as hers, Claude surfaces both and asks which governs. For drifted specifics, meaning names, dates or thresholds that changed between sections, Claude confirms the final value. For skipped gaps, it names blank sections that she might want to complete now rather than later with `--redo`, the flag that re-runs the full interview and overwrites the practice profile.